Nadia coordinates a game studio's response to a matchmaking failure. Different people have been posting progress notes in different shapes, and readers cannot tell whether the cause has been found.

The incident-response skill in Anthropic's Engineering plugin supplies one template for status updates:

```markdown
## Incident Update: [Title]
**Severity:** SEV[1-4] | **Status:** Investigating | Identified | Monitoring | Resolved
**Impact:** [Who/what is affected]
**Last Updated:** [Timestamp]

### Current Status
[What we know now]

### Actions Taken
- [Action 1]
- [Action 2]

### Next Steps
- [What's happening next and ETA]

### Timeline
| Time | Event |
|---|---|
| [HH:MM] | [Event] |
```

The header carries severity on the SEV1 to SEV4 scale, a status of Investigating, Identified, Monitoring or Resolved, the impact, and a last-updated timestamp. Four sections follow: Current Status, Actions Taken, Next Steps with an ETA, and a Timeline table of times and events. Nadia's readers find the stage of the incident in the status field.